**Paused turn, advisor still waiting: what exactly goes in the next request?**

*New to server tools. The response stopped with `pause_turn` and I don't know what to add.*

Add only the paused assistant message. With Claude's advisor tool (beta, Messages API), append that message with its content unchanged, `server_tool_use` block included, and resend. No user message and no `tool_result` block is needed. In the Python SDK:

```python
messages.append({"role": "assistant", "content": response.content})
response = client.beta.messages.create(
    model="claude-sonnet-5",
    max_tokens=16000,
    betas=["advisor-tool-2026-03-01"],
    tools=[{"type": "advisor_20260301", "name": "advisor", "model": "claude-opus-5-6"}],
    messages=messages,
)
```

Use the same advisor tool definition and beta header as before. Without the tool, you get a 400 `invalid_request_error`, since the pending block has no definition to run against. Requests that enable Resumable Messages (beta) continue with a resumption token instead.